A real-estate listings site uses one AWS KMS key for two Claude workspaces, listing descriptions and buyer chat, and wants to shut out all the others. The developer's first idea is to append a second statement beside the one from setup.

For customer-managed encryption keys (CMEK) on Claude Platform, the procedure is a replacement. The existing `AllowAnthropicCMEKCrypto` statement is swapped for a version whose condition is:

```json
"Condition": {
  "StringEquals": {
    "kms:EncryptionContext:anthropic:org_uuid": ["<ORGANIZATION_UUID>"]
  },
  "StringEqualsIfExists": {
    "kms:EncryptionContext:anthropic:compartment_uuid": ["<COMPARTMENT_UUID>"]
  }
}
```

Two things get filled in: the Anthropic organization ID, and the compartment ID (the identifier by which the policy names a workspace) of every workspace that uses the key. Both the descriptions workspace and the chat workspace must appear, since an unlisted workspace can't use the key. A key that already protects data needs one more statement as well.